**`ProxyJump` and `ProxyCommand` in Claude Desktop**

`ProxyJump` and `ProxyCommand` are the two settings that let Claude Desktop reach the host of an SSH remote session through a bastion. Either one goes in the host's entry in the user's `~/.ssh/config`. They differ in client support. `ProxyJump` works only when the device's OpenSSH client makes the connection, and Claude Desktop's built-in SSH client doesn't support it. `ProxyCommand` is among the settings that the built-in client does apply.